**A task that browses most sites without asking**

A user of Claude Desktop on third-party (3P) may notice that Claude moves through most sites in their Chrome or Edge browser with no approval prompt. In version 20.24353.0 or later, this is how the Claude in Chrome extension behaves for a task set to **Skip all approvals**. Prompts don't vanish entirely, because each action on a site rated high-risk by Anthropic needs a confirmation, and admin-blocked sites stay unusable.